**Briefing: Why MCP Builders Should Add Skills**

*Audience:* teams that already run an MCP server, the connector that links Claude to a service such as Notion, Asana or Linear.

*Anthropic's position.* "The Complete Guide to Building Skills for Claude" tells builders with a working MCP server that they have "done the hard part." A skill, which is a folder of instructions centered on a SKILL.md file, is the knowledge layer on top. It captures the workflows and best practices the builder already knows so that Claude can apply them consistently.

*The division of labor.* MCP supplies connectivity, meaning real-time data access and tool invocation, and so settles what Claude can do. Skills teach Claude how to use the service effectively and settle how Claude should do it.

*What the guide says happens without skills.* Users connect the MCP but don't know what to do next. Support tickets arrive asking "how do I do X with your integration." Every conversation starts from scratch, and results are inconsistent because users prompt differently each time. Users then blame the connector when the real issue is workflow guidance.

*What the guide says changes with skills.* Pre-built workflows activate automatically when needed, and tool usage becomes consistent and reliable. Best practices are embedded in every interaction, and the learning curve for the integration is lower.